**What Claude Code permission rules match**

Permission rules in Claude Code match tool calls, not intent, so each rule has edges. A `Read` deny rule such as `Read(./.env)` covers the `Read` tool, and Claude Code also applies it to some Bash commands, including `cat .env`. It doesn't apply to a script that opens the file. A `WebFetch` deny rule for a domain does nothing about `curl` to that same domain unless the sandbox, enabled with `/sandbox`, is on.